Save first, then use: that order applies to the response of a token refresh in Claude Platform Linked billing (beta). The refresh token that you sent has been superseded, so write the response's `refresh_token` to storage before any call uses the new `access_token`. Make the refresh while the customer's access token is still valid, and expect the old one to quit working within a few minutes afterward.